**Which compaction settings are allowed on message threads?**

*Q: Planning to move our Claude conversations to message threads. Can I reuse a bare `{"type": "compact_20260112"}` edit, and does it work on every cloud?*

A: The bare edit returns a 400 error on a thread. A message thread takes the threshold compaction edit (beta) in exactly one form: `pause_after_compaction` is `true` and `instructions` is absent. Setting `trigger` is up to you.

```json
{
  "type": "compact_20260112",
  "pause_after_compaction": true,
  "trigger": { "type": "input_tokens", "value": 100000 }
}
```

Custom `instructions`, or any other variation, also produce a 400. As for platforms, this thread form is available on the Claude API, Claude Platform on AWS, and Claude in Microsoft Foundry. Send it with the beta headers `message-threads-2026-08-12` and `compact-2026-01-12`.